**We've got a Claude Code skill that works well on my machine. What are my options for getting it to the rest of the team or the wider company?**

Claude Code skills, the guidance files written as SKILL.md that Claude Code reads automatically when a request matches, can be shared in four ways:

- through project repositories
- through plugins
- through enterprise managed settings
- through custom subagents

So a skill isn't limited to the person who wrote it. All four routes appear in the Claude Academy course "Introduction to agent skills", which lists sharing skills as one of the abilities you have after finishing it.